A freelance developer has just written scoring code for a client's ticket router. She is unsure whether the scoring itself is correct, and the client has asked how much her careful prompting will really contribute. The Claude Cookbook guide "Classification with Claude" (May 19, 2024) begins with a classifier that ignores the ticket and picks a category at random, written in Python:

```python
import random

def random_classifier(text):
    return random.choice(labels)

evaluate(X_test, y_test, random_classifier)
```

`labels` is the list of category names, `X_test` and `y_test` are the test texts and expected labels, and `evaluate` is the guide's scoring function. The run verifies that the evaluation framework works and establishes a performance baseline. That baseline is a lower bound, which any real approach should significantly outperform. Comparing later Claude classifiers against it lets her quantify how much value her context engineering, such as prompts and retrieved examples, adds.